**Q: I'm writing a new MCP server that needs to know which project folder to work in. I was going to use roots. What should I use instead?**

Pass the directory through a more explicit route. SEP-2577, the Model Context Protocol (MCP) proposal created on 2026-04-14, deprecated Roots (`roots/list` and `notifications/roots/list_changed`) and names four other ways to give a server working-directory context:

- tool parameters
- resource URIs
- server configuration
- environment variables

SEP-2577 describes all four as more explicit than Roots, which only offers informational guidance that servers are not required to respect. Roots still functions during the deprecation period, but the deprecation is a signal to stop building on it, so a new server is better started on one of these four options.